**`press` and `select` on the `$.ui.mount` handle**

`press` and `select` are methods on the handle that `$.ui.mount` returns after drawing a render site in a Claude Code mod test. `press` takes a `key` and presses the `Button` with that key. `select` takes a `key` and a `value`, and picks the option with that value in the `Select` carrying that key. With the handle stored in `ui`, the TypeScript calls look like this:

```typescript
await ui.press({ key: 'more' })
await ui.select({ key: 'size', value: 'large' })
```